# Briefing: the Zoom plugin's Component View (React) example

**Where it lives.** Anthropic's knowledge-work-plugins repository on GitHub has a partner-built section, and the Zoom plugin is part of it. The plugin's README describes it as a Claude plugin for planning, building and debugging Zoom integrations. Among its files for the Zoom Meeting SDK for Web is a short example at this path:

```
partner-built/zoom-plugin/skills/meeting-sdk/web/examples/component-view-react.md
```

**What it claims to be.** The file calls itself a minimal "get it to join" shape for Component View, the embeddable way of presenting a Zoom meeting, in a React app. It tells developers to treat it as a starting point. Three kinds of work are named as coming later: more layout, more state and more event handling.

**Who it is for.** Under the heading "When To Use", the example gives two conditions. The first fits a developer who wants the meeting experience embedded in their own UI. The second fits one who wants Promise-based APIs, meaning calls that return JavaScript Promises for results that arrive later, together with more control over layout. These are the example's own grounds for choosing Component View.

**What to read afterward.** The file ends with a single next step, which is to read `../component-view/SKILL.md`. That skill file is where the example says the full integration and the event patterns are covered. This arrangement matches the README's account of the plugin as a whole, which says it routes users into the right Zoom references without making them read the whole doc tree first.